Nothing can run without the legacy code, so a missing `legacy/$system` folder halts the module rewrite in Anthropic's Code Modernization plugin. Claude is instructed to report the problem and name `/code-modernization:modernize $system --source <path to the code>` as the remedy, with `$system` being the system's name. When the path is present, it is frequently a symlink, and Claude first tells the user where it leads by running `readlink legacy/$system`. Both checks come at the start of the plugin's `modernize-transform` command.